# Five mistaken beliefs about the Anthropic Java SDK

**"It only makes blocking calls."** The SDK supports asynchronous operations on the Claude API as well as synchronous ones. Requests are created with the builder pattern: a chain that opens with something like `MessageCreateParams.builder()` and closes with `.build()`.

**"The samples use `void main()`, so JDK 25 is mandatory."** That style belongs to the samples, which Anthropic writes as JDK 25 compact source files (JEP 512) with a bare `void main()` and `IO.println()`. The library itself requires Java 8 or later. On an earlier JDK, put the sample's body in a class's `public static void main(String[] args)` method and print with `System.out.println(...)`.

**"`fromEnv()` reads nothing but environment variables."** `AnthropicOkHttpClient.fromEnv()` also accepts the Java system properties `anthropic.apiKey`, `anthropic.authToken` and `anthropic.baseUrl`. Each property takes precedence over its matching variable. For credentials, the environment variable is the better choice than a `-D` flag, because other users of the computer might be able to read the command line.

**"Every API key works with no extra header."** A personal or service account key scoped to the organization must be accompanied by a workspace ID in the `anthropic-workspace-id` request header. The SDK offers a per-request option for this.

**"The MCP artifact is a complete SDK."** `anthropic-java-mcp` holds the client-side MCP (Model Context Protocol) helpers and is a second dependency. `AnthropicOkHttpClient` comes from `anthropic-java`, so both are declared, at one version:

```kotlin
implementation("com.anthropic:anthropic-java:3.27.0")
implementation("com.anthropic:anthropic-java-mcp:3.27.0")
```